A lab manager asks IT to stop Claude from clicking and typing in apps on the shared research Macs, while scientists keep asking Claude about files in their project directories. The machines run Claude Duet for Mac on a Team plan.

The `computerUseEnabled` key matches the request. IT deploys a configuration profile for Claude Duet's preference domain and enforces this value, since values count only when the profile enforces them:

```
Preference domain: com.anthropic.aibo.macOS
computerUseEnabled: false
```

Set to `false`, it turns off computer use, the beta feature that lets Claude see, click, and type in allowed apps. It doesn't turn off folders, which let Claude search and read files in folders added in Settings > This Mac. An admin who wants both features gone needs more than this key. On Team and Enterprise plans, the organization's Computer use setting covers both.